# Design note: what a spawn-runner hook leaves behind

A `spawn-runner` hook is the script that the orchestrator of a Claude Code self-hosted environment (public beta on Team and Enterprise plans) runs to start a runner on demand. These are the rules our hook follows for everything that outlives it.

**The runner.** The hook submits it to our platform and exits 0. It never waits for the runner, because the orchestrator stops a hook that is still running at `--hook-timeout`, along with the processes under it. We rejected raising the timeout, since that only postpones the moment the runner is stopped.

**The submit result.** The command that submits the workload is not followed by `|| true`. With that suffix, a refused submit such as one over quota would still yield exit 0, leaving the session waiting on a runner that does not exist.

**Supporting objects.** Anything created besides the workload takes its name from the order ID, as the workload does:

```bash
name="runner-${CLAUDE_RUNNER_ORDER_ID}"
```

Each object gets a separate create command, and an already-exists answer to that command counts as success. When creation fails, the hook normally prints the command's output to stderr. The exception is an object that holds a secret: there the hook prints a fixed message, because what it prints ends up in the orchestrator's log.

**Background processes.** If the hook leaves a process running, that process writes to a file that the hook's user can create, and not to the hook's stdout or stderr. The redirect sits ahead of the `&`, with `your-background-command` standing for the real command:

```bash
your-background-command >> "$HOME/claude-runner.log" 2>&1 &
```